One fresh test session ran `ls` successfully, and the developer of a genealogy research assistant is ready to call the migration finished and lift the cluster's maintenance exclusion. The assistant runs on self-hosted Claude Managed Agents on Google Kubernetes Engine (GKE), and its sandboxes have just moved from Agent Sandbox `v1alpha1` to `v1beta1`.

A new session is half of the test. An older session must run a command as well. When either one fails, the log of the dispatcher, which gives each session its sandbox pod, is the place to look:

```bash
kubectl -n cma logs deployment/cma-dispatcher
```

The maintenance exclusion stays until two conditions hold together: the new session and the older one both work, and `v1alpha1` appears in neither of the migration's two version checks. The developer reopens a family-tree session from before the move and runs a command there next.